# Troubleshooting: The Setup Banner Stays or Returns in Claude for Government

**Symptom.** You own an organization in Claude for Government, and the setup banner in the organization admin portal has either never cleared or has come back after it was gone.

**Cause.** The banner follows the state of your required setup items. It disappears once all of them are complete. If one of them later becomes incomplete, the banner shows up again without anyone turning it back on. A spend cap that is set too low is one example of what can bring it back.

**Diagnosis.**

1. Open the organization setup wizard from the banner. The wizard goes through the items in order, shows the ones that are done, and tells you when an item is waiting on another person or party.
2. Go to **Finish**, the final step, for the complete readiness checklist of your organization. The Readiness page documentation describes what the individual checks mean.
3. Read the lines on the **Seats & credits** step. Each is a check taken from the Readiness page, and each names who it is waiting on.

**If Seats & credits gives you nothing to fill in.** That is expected. The step reports status and is not a form. Seats are allocated outside the wizard, and credits are added by Anthropic to the billing account your organization draws from. When a line there is still open, the name on that line tells you whose action is outstanding.

**Resolution.** The banner clears once every required item is complete again.